# Decision Guide: A Zoom App Doesn't Work

The "Common Issues" page in the zoom-apps-sdk skill of the Zoom plugin (`partner-built/zoom-plugin` in Anthropic's knowledge-work-plugins GitHub repository) offers quick diagnostics for the Zoom Apps SDK. Besides a diagnostic table, an error code list and runtime debug checks, it has a workflow that sorts a failure by its visible symptom. Start with whichever question matches.

**Is the panel blank, with no errors?** Suspect the domain allowlist. Open the Zoom Marketplace, go to Feature > Add Allow List, and add the app's domain.

**Does the console show a JavaScript error?** Read its wording.

- "redeclaration", in full `SyntaxError: redeclaration of non-configurable global property`, results from declaring `let zoomSdk`. Write `let sdk = window.zoomSdk` instead.
- "not defined", in full `zoomSdk is not defined`, means the SDK script is not loaded. Add `<script src="https://appssdk.zoom.us/sdk.js"></script>`.

**Does an API call return an error code?** The code names the problem.

- `INVALID_PARAMETERS` signals a wrong argument format, so compare the call with the parameter shape in the API docs.
- `NOT_SUPPORTED` signals that the API is not available in the current context, so check the running context and the `unsupportedApis` list that `config()` returns.
- `INTERNAL_ERROR` signals a failure inside the SDK, so retry and check the Zoom client version.

**Did the app work locally and fail after deployment?** Confirm that the domain allowlist was updated, that HTTPS is configured, and that cookies carry SameSite=None and Secure=true.